Accusing a supplier on half the picture is the risk when only supporting evidence crosses from quality to purchasing. In the claude-for-manufacturing plugin, the `root-cause-capa` skill never issues one unqualified verdict: it ranks candidate causal chains and attaches evidence on both sides. Dropping the contradicting side would turn a ranked hypothesis into a confident claim by the time `supplier-quote-request` reads it. For that reason the supplier-caused flag contract, which carries the finding between the two skills, makes `evidence_against` a required field, present even when it holds nothing.